**When the agent edits a file under `/mnt/memory/`, is that just scratch space that vanishes with the container? I figured only my own API calls got recorded in the history.**

Those edits are kept and recorded. In Claude Managed Agents, writes the agent makes under a memory store's mount at `/mnt/memory/<store-name>/` are persisted back to the store. They produce memory versions just as host-side `memories.update` calls from your application do. A memory version (`memver_...`) is an immutable snapshot made for each mutation, so the audit trail covers agent changes as well as yours. This applies to a store attached with `"read_write"` access, the default. On a `self_hosted` environment the directory is a synced local copy, so other sessions see a write only after sync. Memory stores are in public beta.